Drafting a budget, the founder of a small translation startup needs per-token rates for each Claude model. A token is the unit of text that this kind of usage is billed in.

Anthropic's model comparison of November 12, 2026 gave prices per million tokens, input first and output second, for usage billed by the token:

- Claude Haiku 5.5: $0.10 / $0.50 for prompts up to 100k tokens, and $0.50 / $2.50 for longer prompts
- Claude Sonnet 5.5: $2 / $10
- Claude Opus 5.5: $4 / $20
- Claude Fable 5.2: $8 / $40

The Haiku 5.5 threshold matters if her prompts are very long, since crossing 100k tokens raises both rates fivefold. Opus 5.5 was listed at twice the Sonnet 5.5 rate and half the Fable 5.2 rate.